**Questions and answers for docs maintainers: the Redocly plugin**

*What is the plugin for?*
The Redocly plugin, found in the Claude marketplace on claude.com, helps to write, lint and document APIs with Redocly. It supplies skills in three areas, namely Redocly CLI, lint rules and Redocly docs projects.

*Can it look things up in Redocly's own documentation?*
Yes. The plugin provides live search across the Redocly documentation, and that search runs through the Redocly MCP server.

*Which skill handles day-to-day page work?*
That is `redocly-authoring`, which is used when content in a Redocly project is written or changed. On the structural side, it covers adding pages, moving them, renaming them, and choosing file names and URLs. Within a page, it covers links and images, page titles, front matter and Markdoc tags.

*Which skill handles the recheck settings?*
The `recheck-config` skill does. It applies when someone creates or tunes the recheck block and the `recheck/*` presets in a project's `redocly.yaml` file. Its work includes choosing presets, setting severities from measured counts, adding exceptions, adopting a baseline and validating.

*How does a maintainer tell those two skills apart?*
The object of the change decides it. Moving a page, changing its title or editing its front matter alters content, which is `redocly-authoring` work. Choosing a `recheck/*` preset, setting a severity or adding an exception alters the recheck configuration in `redocly.yaml`, which is `recheck-config` work.